**My Vaadin 25 app works, but it looks like the stock theme. If I tell Claude to "make it look good", is there a skill in the Vaadin Skills plugin meant for that sort of vague request?**

Yes, vaadin-frontend-design is meant for it. The skill's description in the Claude marketplace quotes "make it look good" as a request that should trigger its use. Its job is to guide the agent in creating visually distinctive, polished Vaadin 25 interfaces that go beyond default theme styling. It is a separate skill from aura-theme, which belongs to the same Vaadin Skills plugin and generates and customizes Vaadin Aura theme CSS configurations.